**Why is my private repo missing after I connected GitHub in the browser?**

*I linked GitHub at claude.ai/code for Claude Code cloud sessions, so shouldn't all my repos show up? Our company's private one isn't in the selector.*

Linking your account isn't enough for private repositories. With a browser connection, a private repository is listed only when the Claude GitHub App has access to it.

Install the app from https://github.com/apps/claude/installations/new on the account or organization that owns the repository, and grant the app access to that specific repository. For a company repo where you can't do this yourself, ask an organization owner to install or approve the app. This rule applies to browser connections; a connection made with `/web-setup` in the Claude Code CLI uses your `gh` token's access instead.